A ceramicist who sells mugs through her own website has noticed that almost nobody finds the shop through search. She already uses Claude and wonders whether there is an add-on that deals with getting found online.

The Claude marketplace on claude.com lists a plugin for this called OpenSEO. SEO stands for search engine optimization, the work of helping a site show up in search results. OpenSEO's tagline on its listing is "SEO made simple."

To get it, she goes to the OpenSEO listing at https://claude.com/marketplace/plugins/openseo and uses the "Add to Claude" link, which opens in a new tab. The same page names the tools the plugin provides, covering areas such as keyword research and site audits.